Mei, a cloud architect, is drawing up a table of how her company reaches Claude. One team uses Claude Code through Claude for Enterprise, where Anthropic has agreed not to store prompts and replies. A second team runs Claude on Amazon Bedrock. Mei is about to copy the first team's entry into the second team's row.

The copy would be wrong. The first team's arrangement is Zero Data Retention (ZDR) for Claude Code on Claude for Enterprise, which means Anthropic does not store prompts and model responses after the response returns, except where needed to comply with law or combat misuse. It applies to Anthropic's direct platform and nowhere else.

For Claude deployments on Amazon Bedrock, Google Cloud's Agent Platform or Microsoft Foundry, the place to look is that platform's own data retention policies. Mei fills in the second row from Amazon Bedrock's policies.